A legal operations analyst is comparing candidate feeds and wants to know which will be easy to pull in automatically and which will need extra work or a signup. The Regulatory Source Catalog used by the reg-feed-watcher skill, in the regulatory-legal plugin of Anthropic's claude-for-legal repository, answers this in two columns. Format ranks what a feed returns: a JSON API is structured and best, RSS/Atom is semi-structured and good, an HTML page needs scraping or change detection, and an email-only source requires a Gmail or Outlook MCP. Auth says what access takes: None means open, Key means a free but registered API key, and Paid means a subscription. The analyst should also look for the ⚠️ mark. It flags sources that users or regulators have reported as unreliable or discontinued, and those should be verified before they are configured.